Out of the box, the Claude Managed Agents dispatcher for Kubernetes serves HTTPS on `:8443`, loads `tls.crt` and `tls.key` from `/etc/cma-dispatcher/tls/`, and writes its logs as text. Each of these can be changed on `cma-dispatcher`. A different address goes in `-listen`, other certificate and key paths go in `-tls-cert-file` and `-tls-key-file`, and JSON logs are selected by giving `-log-format` the value `json`.